A researcher who starts an analysis chat on the web can open that same chat on desktop or on mobile, and projects carry across all three in the same way. That is how the current Claude Science works now that it is part of Claude. With the closed Claude Science desktop app, work happened on whichever computer or server had the app installed.